Debugging a rejected signature on Claude Platform on AWS can start with two comparisons, since the error is generic and doesn't name the cause. First, look at the region in the endpoint URL and confirm that the request was signed for that same region. Second, read the last part of the cURL `--aws-sigv4` value, whose format is `aws:amz:<region>:<service>`, and confirm that the service is exactly `aws-external-anthropic`.